**Q: New to this. If I tag Claude in a Slack channel and ask it to update a ticket, is it logged in as me when it does that?**

It isn't. In channels, Claude Tag acts under service credentials of its own rather than under the account of whoever tagged it. The identity depends on where the work happens:

- **In Slack**, it is the Claude app.
- **For code work**, it goes through the Claude GitHub App.
- **In every other connected tool**, such as your issue tracker, it uses a service account whose credential a connector holds.

Your ticket update would come from the service account connected for that tool. Your own access comes into play in a channel only if you allow Claude to use your personal connectors for your own task.